**Q: I've run Cell Ranger for years. My assumption is that the 10x Genomics Cloud extension for Claude only reports job status, and that uploads and QC aren't covered. True?**

No, the listed capabilities go beyond status reporting. The 10x Genomics Cloud extension lets Claude interact with the 10x Genomics Cloud platform, and its page in the Claude plugin marketplace names five things that users can do with it. They can execute Cell Ranger analysis, upload data, track pipeline progress, retrieve results and perform quality control checks. Progress tracking is the status function you had in mind, and it is only one of the five. Data upload and quality control (QC) checks both appear on the list, along with running the analysis and getting the results back.